**The `the hook did not finish` error**

`the hook did not finish` is an error on a refused tool call in Claude Code's Code Mode, the experimental feature in which Claude writes JavaScript to make tool calls. It has two meanings: your `PreToolUse` hook timed out, or your agent hook ended without a decision. The error isn't limited to calls made from code. After Claude has run code, you can see it on calls outside code too.